The improve-description skill, part of the SEO Optimize Listing for Etsy plugin in the Claude marketplace, rewrites an Etsy listing description so that buyers and Etsy search understand it. While rewriting, it keeps every size, material, care, licence and delivery detail. It is meant for when a seller asks to improve, rewrite or shorten a description.